The university network that Ines looks after sends different hosts to different proxies, and a script on an internal server holds those rules. One fixed proxy address for Claude would ignore them.

Claude Desktop on 3P, from version 1.44121.1, has a managed key for this case. `egressProxyPacUrl` takes an `http://` or `https://` URL to a PAC (proxy auto-configuration) script, for example `http://wpad.example.com/proxy.pac`.

The three parts of the product use it differently:

- The app evaluates the script per request.
- The agent, the Claude Code engine, receives only the single proxy that the script returns for the inference endpoint.
- On macOS and Windows, the sandboxed shell is handed a copy of the script when the sandbox starts and evaluates it per request itself.

Ines should therefore check the script's answer for the inference endpoint, because that answer is the one proxy the agent gets.